**Guideline-generation skill: no working folder set**

Tribe AI's Brand Voice plugin includes a guideline-generation skill that normally saves the brand voice guidelines it produces to `.claude/brand-voice-guidelines.md` inside the user's working folder. The skill also covers the case in which no working folder is set. It then tells Claude to skip the file save and to let the user know that the guidelines will only be available in the current conversation.